**Q: I'd like to run the email-agent demo's migration from my terminal using Bun, without creating a script file first. Possible?**

Yes. In the email-agent demo of anthropics/claude-agent-sdk-demos, you can hand an inline script to `bun run -e`:

```bash
bun run -e "
import { Database } from 'bun:sqlite';
import { readFileSync } from 'fs';

const db = new Database('database/emails.db');
const migration = readFileSync('database/migrations/add-imap-uid.sql', 'utf-8');
db.exec(migration);
console.log('Migration complete!');
"
```

The script imports `Database` from `'bun:sqlite'` and `readFileSync` from `'fs'`, opens the SQLite file `database/emails.db`, and reads the migration as `'utf-8'` text. The call to `db.exec(migration)` runs the SQL. Strings inside the script use single quotes, while the whole script is wrapped in double quotes for the shell.